**What wire format sits behind the C# SDK's streams?**

*Auditing how our app talks to the Claude API. Which Anthropic C# SDK calls stream, and is it always server-sent events?*

Not always. Streaming methods generally correspond to either SSE (server-sent events) or JSONL responses. In both cases the SDK hands your code a stream of chunks through `IAsyncEnumerable`, and each chunk can be handled as soon as it arrives.

For the audit, go by method name. Every streaming method carries a `Streaming` suffix, as in `client.Messages.CreateStreaming`, the streaming form of `client.Messages.Create`. The suffix is there even on methods that have no non-streaming variant, so its presence tells you a method streams but doesn't imply that an unsuffixed version exists.